# Worked example: one tutoring session crosses between Claude Haiku 4.5 and Claude Haiku 5.5 twice

A tutoring app on the Messages API uses a router, which is code that chooses a model for each turn. Follow what happens to the thinking blocks, the content blocks that hold the model's reasoning.

**Turns 1 to 3** go to Claude Haiku 4.5:

```json
{
  "model": "claude-haiku-4-5",
  "max_tokens": 16000,
  "thinking": { "type": "enabled", "budget_tokens": 8000 },
  "messages": [{ "role": "user", "content": "..." }]
}
```

**Turn 4** is routed to Claude Haiku 5.5, which rejects that `thinking` value with a 400 error, so the settings change:

```json
{
  "model": "claude-haiku-5-5",
  "max_tokens": 16000,
  "thinking": { "type": "adaptive" },
  "output_config": { "effort": "medium" },
  "messages": [{ "role": "user", "content": "..." }]
}
```

The `messages` arrays are abbreviated here. In the real request the router includes every turn so far, as a router or fallback should whenever it moves a conversation between models. This direction, 4.5 to 5.5, preserves the reasoning.

**Turn 6** falls back to Claude Haiku 4.5, again with the full history. The older model can't read blocks written by Claude Haiku 5.5, so the API leaves them out of the request and reports no error.

**The next morning** a worker loads the session from storage and resumes it on Claude Haiku 5.5. If the worker's account is not the one that produced the blocks and isn't linked to it, the API drops them, once more without an error. The app avoids this loss by replaying each stored session through the account that produced it.